A retry that lands on one of Claude Fable 5.2's permitted fallback targets counts as a turn on another model, so the Claude API's rule for switching away applies. Under that rule, turns on any model outside a set of three run without the reasoning that Claude Fable 5.2 or Claude Mythos 5.2 produced. The three that retain it are Claude Opus 5.6, Claude Fable 5.2, and Claude Mythos 5.2.